`resource.id()` reads the identifier of a Managed Agents session resource, the object that the Anthropic Java SDK returns from `client.beta().sessions().resources().add(...)`. A resource here is an item attached to a session, such as an uploaded file. It receives an ID of its own, which begins with the prefix `sesrsc_`, as in `sesrsc_01ABC...`.

```java
var resource = client.beta().sessions().resources().add(session.id(), ResourceAddParams.builder()
    .betaManagedAgentsFileResourceParams(BetaManagedAgentsFileResourceParams.builder()
        .fileId(file.id())
        .build())
    .build());
System.out.println(resource.id()); // "sesrsc_01ABC..."
```